When to replenish and in what quantity, how to optimize markdowns, what demand to expect for a new product, how to plan a season, and what will sell by SKU (individual product item), store and region are all questions that an AI system can address with recommendations drawn from sales patterns, seasonality, trends and external factors. Nothing is acted on until human buyers and planners have reviewed it. Anthropic's Enterprise AI Transformation Guide for Retail describes this setup as its demand forecasting and inventory optimization pilot.